**No URL and no upload step: how does the PDF reach Claude?**

A PDF with no web address can go to Claude in the same Messages API call as the question about it. Encode the file, then place the result in a `document` content block with a `base64` source. On Amazon Bedrock and on Google-managed Claude Models on Google Cloud, this is the only PDF source available. The Python SDK call below assumes `pdf_data` already holds the base64 string.

```python
import anthropic

client = anthropic.Anthropic()
message = client.messages.create(
    model="claude-opus-5-6",
    max_tokens=1024,
    messages=[
        {
            "role": "user",
            "content": [
                {
                    "type": "document",
                    "source": {
                        "type": "base64",
                        "media_type": "application/pdf",
                        "data": pdf_data,
                    },
                },
                {"type": "text", "text": "List the dates mentioned in this document."},
            ],
        }
    ],
)
```